**Q: We have ZDR for Claude Code, so projects we migrate from claude.ai/design fall under zero retention too, correct?**

That's not correct. Zero data retention (ZDR) doesn't cover artifacts, and a standalone Claude Design project becomes an artifact when it moves to Claude.

Moving is still an option. An organization with ZDR for Claude Code can move projects once an owner turns on artifacts. If artifacts stay off in your organization, download your projects from the standalone version before it closes on December 14, 2026. Downloads don't include chats or comments, so save anything you need from those separately before that date.